**Q: Pre-merge check in single-agent-loop-kit: what do I run first?**

Run `chain_coverage.py`, once for each agent in the pair. Step 2 of Anthropic's single-agent-loop-kit, which merges two subagents into one, tells Claude to do this before changing anything:

```bash
python3 <skill folder>/scripts/chain_coverage.py <traces file> .claude/hillclimb/<flow> baseline --exclude <router> --agent <name>
```

The router goes in `--exclude`, and the agent being checked goes in `--agent`. The script lists chains, meaning sequences of agents that run in a row. Every chain it lists needs a baseline task in the eval that runs the whole chain and grades its end, as step 1 of the kit describes.